The model default in Claude Enterprise is the model that members use unless they choose another in the model picker, and most members never touch the picker. When the default is the most capable model at a high effort level, the organization's most expensive configuration carries most of its usage. Making a mid-range model the default, either organization-wide or per role, and capping the effort level a role can use for routine work moves more spend than most changes to spend caps.